**Q: So my MCP server sends people a link to finish a setup step on our site. Some of them continue in Claude before they've actually finished. Do I just send the link again?**

Don't resend it. With a link elicitation (a Model Context Protocol, or MCP, request asking the person to open a page in their browser) on specification version 2026-07-28, Claude sends the tool call again when the person continues. If the work on your page isn't complete at that point, return a tool error, meaning a result with `isError: true`, and say what is missing. Returning the same link request would show the person an identical request with no explanation of why it came back.